**Q: I keep hearing about a Claude Code plugin that everyone seems to use, but I can't find it in Anthropic's catalog. Does that mean it's gone?**

Probably not. A marketplace in Claude Code is a catalog of plugins, and Anthropic's own marketplaces, such as the official `claude-plugins-official`, don't hold everything. Plenty of popular plugins appear in none of them. Their authors publish them in marketplaces of their own, known as third-party marketplaces.

Look for the author's marketplace repository. Once you have it, add it in a Claude Code session with `/plugin marketplace add <owner>/<repo>` and install from there. Anthropic doesn't review third-party marketplaces, so read the Claude Code "Plugin security and trust" guidance before adding one.